To link short working-memory tables with the fuller files behind them, three tables each close with a pointer line. In order, these end the People, Terms and Projects tables:

```markdown
→ Full list: memory/glossary.md, profiles: memory/people/
→ Full glossary: memory/glossary.md
→ Details: memory/projects/
```

A Me section comes before them, holding name, role, team and a one-sentence account of the user's work, and a Preferences section follows. Together the five make up the `CLAUDE.md` template of the memory-management skill, in the productivity plugin of Anthropic's anthropics/knowledge-work-plugins repository.